Staff at a chain of cinemas rely on an internal assistant, written in-house, that reports sales and suggests promotions. The developer who inherited it suspects parts of the design could be better, but a full rewrite is off the table.

Claude for commerce, an open-source blueprint with reference shopping and merchant agents, includes a Claude Code plugin whose `/review-commerce-agent` command targets an agent that is already running. The command first maps the existing agent, then compares it with the reference implementation, and finally converts the parts the developer picks.

```
/review-commerce-agent
```

Because the developer chooses what gets converted, the cinema chain can adopt the reference design piece by piece. Building a new agent from nothing is a different command, `/scaffold-commerce-agent`. The plugin uses the cloned Claude for commerce repository as its reference, so the developer clones it and installs the plugin following the README.